Choosing which geography serves a Managed Agents (beta) agent's model requests comes down to two values, `"us"` and `"global"`. The choice can be made in the `model` object when the agent is created, or for one session in the `model` override of an `agent_with_overrides` object. In both places the key to set is `inference_geo`.

```python
agent={"type": "agent_with_overrides", "id": "agent_abc123", "model": {"id": "claude-opus-5-6", "inference_geo": "us"}}
```